`ADMIN_KEY` is a required environment variable on the event server of Agent Battle, the Minecraft workshop demo in anthropics/cwc-workshops. It is the facilitator key for `/admin` and `/api/admin/*`, and it must stay private and differ from `WORKSHOP_KEY`, the secret shared with participants' bots. If `ADMIN_KEY` is unset while `WORKSHOP_KEY` is set, the server generates an unguessable ephemeral key, so the admin panel cannot be reached until a key is set explicitly. The server never falls back to the workshop key.